**Q: Our pipeline marks a Claude batch job green as soon as the status reads `"ended"`. Yesterday it went green and some rows had no answer. Doesn't "ended" mean everything worked?**

It doesn't. In Claude's Message Batches API, a `processing_status` of `"ended"` says that processing is over, and the batch may still include failed requests. With the Anthropic Python SDK, check the totals on the retrieved batch before declaring success (`message_batch` is the object returned when you created it):

```python
batch = client.messages.batches.retrieve(message_batch.id)
print(f"Succeeded: {batch.request_counts.succeeded}")
print(f"Errored: {batch.request_counts.errored}")
```

Those counts tell you how many, not which ones. To find the rows without answers, iterate over `client.messages.batches.results(message_batch.id)`, where every result carries its own outcome type: `"succeeded"`, `"errored"`, `"canceled"` or `"expired"`.